A reliability engineer wants to know that the claude-agent-sdk-python downloader tells permanent problems from passing ones. Retrying a bad page or a missing program wastes time, while giving up on a brief network error breaks builds for no reason.

The repository's `verify` skill lists three failure paths of `download_cli.py` to drive, using a stub `curl` controlled by environment variables:

1. Serve an HTML error page through `CURL_BODY`, or an empty body, to prove that the body check refuses it with no retry.
2. Empty the `PATH` to prove that a missing `curl` fails fast, in one attempt.
3. Set `CURL_EXIT=22` to prove that a genuine transient failure is still retried, across 3 attempts.

An empty `CURL_BODY` is read as unset by the standard stub, so the empty-body case needs a separate stub that runs `: > "$out"`.